# Recipe: Validating an Expiry Before a Files API Upload

A file stored with the Claude Files API remains until it is deleted, unless the upload gave it an expiry. The expiry comes from `expires_in_seconds`, passed alongside `file` in the TypeScript SDK's `client.files.upload` (SDK 0.119.0 or later, no beta header). The value is fixed once the upload is done and cannot be changed later, which makes a check before the call worthwhile.

The rules to encode are these:

- `expires_in_seconds` is a whole number.
- Its minimum is 3,600 (1 hour) and its maximum is 7,776,000 (90 days).
- The clock starts at the upload.

```typescript
import Anthropic, { toFile } from "@anthropic-ai/sdk";
import fs from "fs";

const client = new Anthropic();

async function uploadPdfFor(path: string, seconds: number) {
  if (!Number.isInteger(seconds) || seconds < 3600 || seconds > 7776000) {
    throw new Error("Expiry must be a whole number from 3600 to 7776000");
  }
  return client.files.upload({
    file: await toFile(fs.createReadStream(path), undefined, {
      type: "application/pdf",
    }),
    expires_in_seconds: seconds,
  });
}

const temporary = await uploadPdfFor("report.pdf", 86400);
```

With this guard, 86400 (one day) passes, while 1800 and 5400.5 are stopped locally.

The function checks time only. Size has separate limits: 500 MB for one file and 1 TB in total for an organization.

Callers should choose `seconds` with the whole job in mind, since a Messages API request that references an expired file fails. They should also avoid treating the expiry as proof that data is gone. It is not a guaranteed-deletion control, and the File expiration part of `https://platform.claude.com/docs/en/build-with-claude/files.md` explains what to know before relying on it for data handling.